**Three fields compared: `enabled`, `mode` and `max_size` in the plugin-settings example script**

The plugin-settings skill in Anthropic's plugin-dev toolkit includes a complete bash example that loads `.claude/my-plugin.local.md`, a markdown settings file whose values sit in YAML frontmatter between `---` markers. The example reads three fields and handles each a little differently.

| Field | Kind | Value when the file is missing | Double quotes stripped? | Check after parsing |
|---|---|---|---|---|
| `enabled` | boolean | `true` | no | must be `true` or `false` |
| `mode` | string | `standard` | yes | none |
| `max_size` | numeric | `1000000` | no | must match `^[0-9]+$` |

The third column applies when the test `[[ ! -f "$SETTINGS_FILE" ]]` is true. The script regards a missing file as acceptable, sets `ENABLED=true`, `MODE=standard` and `MAX_SIZE=1000000`, and keeps running.

Quote handling differs by type. The value of `mode` passes through an additional filter, `sed 's/^"\(.*\)"$/\1/'`, which drops a pair of double quotes around it. Neither `enabled` nor `max_size` passes through that filter.

The two checked fields share one recovery pattern. A bad value produces a warning on stderr and a reset to the default, and the script does not exit:

```bash
if [[ "$ENABLED" != "true" ]] && [[ "$ENABLED" != "false" ]]; then
  echo "⚠️  Invalid enabled value, using default" >&2
  ENABLED=true
fi

if ! [[ "$MAX_SIZE" =~ ^[0-9]+$ ]]; then
  echo "⚠️  Invalid max_size, using default" >&2
  MAX_SIZE=1000000
fi
```

These rules combine. A line such as `max_size: "500"` keeps its quotes, fails the digits-only regex and is replaced by `1000000` with a warning, whereas `mode: "lenient"` is read as `lenient`.